**How do I check whether one of our service accounts belongs to a particular workspace through the Claude API?**

Use the Get Service Account Workspace Member endpoint, which retrieves a single service account's membership in a single workspace:

```
GET /v1/organizations/workspaces/{workspace_id}/service_accounts/{service_account_id}
```

Put the workspace's ID and the service account's ID into the path, and the response is the membership record for that pair. Authentication is the part to get right. The endpoint requires an OAuth access token that carries the `org:admin` scope, and it does not accept Admin API keys, so an Admin API key cannot stand in for that token on this request.